**Is there a way to get Claude to pull numbers from the DHS Program surveys?**

Yes. The Claude marketplace has a listing called Demographic and Health Surveys, described as "Data from The Demographic and Health Surveys Program." It is an MCP that lets AI tools query the DHS Program's public aggregate-indicator API, so what comes back are aggregate indicators drawn from the program's household surveys on population, health, and nutrition. The listing page carries an "Add to Claude" link, and the MCP's tools include `list_dhs_countries`, `list_dhs_indicators` and `search_dhs_indicator_data`.